**What `reason: "model_binding_mismatch"` reports**

`"model_binding_mismatch"` is the reason attached to each thinking block that the API dropped because the receiving model can't read it. The entries appear in `input_transformations` when the request carries the `thinking-binding-controls-2026-08-01` beta header. For Claude Fable 5.2 conversations, a router switch, a client-side retry or a classifier refusal fallback to another model, Claude Fable 5.1 included, can cause such drops. The request succeeds, but the new model proceeds without that reasoning, which can raise cost and latency on the first turn after the switch.